A systems administrator installs MCP tooling on a headless server that has no OS keychain. He assumes sign-in tokens will stay in memory and vanish when the session ends.

That is not how `mcpdo`, the experimental MCP Inspector connection client, behaves. Where no OS keychain exists, it writes tokens to the shared `secrets.json` file and never holds them as an in-memory store. The reason is architectural: each `mcpdo` command and the `mcpdod` background daemon run as separate processes. The file is plaintext unless a key is supplied, so he should supply one if he does not want readable tokens on disk. To drop a server's tokens when he is done, he runs:

```bash
mcpdo disconnect my-server --clear-auth
```